**Code review: moving a Claude Managed Agents environment to self-hosted**

The change under review is meant to run the agent's tools on the team's own infrastructure. The author submitted this TypeScript:

```ts
const env = await client.beta.environments.create({
  name: "my_env",
  config: {
    type: "self_hosted",
    networking: { type: "limited", allow_package_managers: true, allow_mcp_servers: true },
  },
});
```

**Type: correct.** Switching from `"cloud"` to `"self_hosted"` is how tool execution leaves Anthropic's infrastructure for ours.

**Networking: remove it.** That block was carried over from the cloud version. It does not apply to self-hosted environments, because we control egress. A reader would assume it restricts our container. The config should be:

```ts
const env = await client.beta.environments.create({
  name: "my_env",
  config: { type: "self_hosted" },
});
```

**Beta value: nothing to add.** A comment asked whether `managed-agents-2026-04-01` must be passed here. The SDK supplies it automatically for this call.

**Description: fix the claim that "the whole agent now runs on our side."** The agent loop remains with Anthropic. Our container executes `bash`, file operations and code, and it does so through an outbound-polling worker, which this change does not yet account for.

**Resources: retest.** `file` and `github_repository` mounting and memory stores behave differently under self-hosting than in a cloud environment, so cloud test results do not carry over.

**Cleanup: pick deliberately.** The plan removes the old cloud environment with `DELETE /v1/environments/{id}`. The cleanup script should treat 204 as the success status for that request.